**Q: I'm piecing together a timeline for an old TypeScript project on Anthropic's Bedrock SDK. When did images, the Messages API and `beta.messages.create()` appear?**

The first two share a date. In `@anthropic-ai/bedrock-sdk`, version 0.8.0 added support for image inputs and version 0.9.0 added the Messages API, and both releases are dated 2024-03-04.

The beta method has two dates. The SDK's release notes list the addition of the `beta.messages.create()` method under version 0.11.0 (2024-10-22) and again under version 0.21.0 (2025-05-09). For an accurate timeline, record both entries, with 0.11.0 as the earlier listing and 0.21.0 as the later one.